Partway through a session in the Claude Managed Agents beta, an application may need to give the agent extra context with system-level privilege and have it persist. The event for this is `system.message`, whose context holds for the accompanying turn and each subsequent one. Check first that the session's primary model accepts it, since an unsupported model causes a rejection from the API carrying `model_does_not_support_mid_conversation_system`.